**Keeping people on sensitive files during the move to enforcement**

Some files should always get a human approval, no matter how Claude's review turns out. Identify them ahead of time and cover them with a policy rule whose `paths` list is narrowed to those files. Settle as well which branches will have their merges gated by the check. Leave GitHub's own count of required approvals untouched until the final step of the switch is done. These three points are the preparation for taking a Claude Approvals policy in `.claude/approvals.yml` out of observe mode and enforcing it.